`downloads` is one of the permissions you must grant to install and use Claude in Chrome, the browser extension for Google Chrome that lets Claude read, click, and navigate websites alongside you. It allows Claude to download files from websites and to open them. Claude uses it when you ask it to save files or work with files as part of an automated workflow. Claude in Chrome is available on paid plans: Pro, Max, Ultra, Team, and Enterprise.